**How do I see which members one of our company's Plugins is set up for?**

Call List Plugin Installation Settings in the Claude API's Plugins API: `GET /v1/organizations/plugins/{plugin_id}/installation_settings`. It returns the installation settings of an organization-owned Plugin, and those settings are the records that say which members the Plugin is for. Results are ordered with the most recently created setting first, so the order follows when each setting was created, not when it last changed. The endpoint covers organization-owned Plugins only; asking about a member-owned Plugin gives a 404. The Plugins API is offered to Claude Enterprise organizations only, and not to Claude Platform (Claude Console) organizations or organizations with HIPAA readiness enabled.